Refusal billing on the Claude API depends on when the refusal arrives and on its category. A refusal is a response ended by a safety classifier, with `stop_reason` set to `refusal`. One that lands partway through the response is billed. One that lands before any output is billed as well in some categories, where the category is the policy area named in `stop_details`.